**My old trick for getting JSON was to start Claude's reply with an opening brace. I figured I'd keep doing that alongside a schema, for extra safety. Fine?**

No, you have to drop it. Writing the start of Claude's reply yourself is called message prefilling, and it's incompatible with JSON outputs. On the Claude API, a request that sends a schema in `output_config.format` can't also prefill the response.

Remove the prefilled text and describe the structure that you want in the schema, either as JSON Schema or as a type in your SDK's language. Claude returns JSON that follows it in the response's text content block. Check the stop reason before parsing, since a refusal or the token limit can end a response early.